Visitors type short notes into a science museum's digital guestbook, and each note must be checked before it appears on the lobby wall. The developer already has `assessment_prompt`, a string holding the note, the unsafe categories with definitions and a request for JSON only. What remains is the call and the parsing.

Anthropic's definition-based moderation example for the Claude API sends that prompt as one user message to `claude-haiku-4-5-20251001`, a Haiku model chosen for lower cost, with `max_tokens=200`. Here `client` is the Python SDK client:

```python
response = client.messages.create(
    model="claude-haiku-4-5-20251001",
    max_tokens=200,
    messages=[{"role": "user", "content": assessment_prompt}],
)

text_block = next(block for block in response.content if block.type == "text")
assessment = json.loads(text_block.text)

contains_violation = assessment["violation"]
violated_categories = assessment.get("categories", []) if contains_violation else []
explanation = assessment.get("explanation") if contains_violation else None
```

The code parses the first text block. The function returns these three values, and a clean note yields `[]` for the categories and `None` for the explanation.